**Step by Step: Generating API Documentation with an Evaluator-Optimizer Loop**

An evaluator-optimizer workflow, as Anthropic's guide "Building Effective AI Agents" describes it, puts two AI systems in iterative cycles. One generates content, the other evaluates it and provides feedback, and the exchange repeats until quality standards are met. The guide's illustration is a hypothetical software development organization that produces API documentation from its codebases.

**Code input.** The development team submits the API codebase to the documentation generation system.

**First draft.** A generator agent analyzes the codebase and writes initial documentation covering endpoint descriptions, parameters, examples and authentication requirements.

**Technical check.** A technical evaluator agent validates the draft against the actual code implementation. It looks at parameter types, endpoint coverage and the correctness of examples.

**Refinement.** The generator incorporates the feedback and keeps improving the documentation until all criteria are met. According to the guide, this process typically runs 2-4 cycles.

**Publication.** The finished documentation is automatically published to the developer portal with interactive examples and reference materials.

The two agents show the general division of roles in the pattern. A generator creates initial responses and folds feedback into successive improvements. An evaluator assesses the content against predefined criteria and offers actionable guidance. The guide compares this to collaboration between a writer and an editor, in which specific suggestions are incorporated in revised drafts.

On the trade-off involved, the guide says that the pattern delivers significant improvements when properly implemented, and that it comes with higher token costs.